**I'm done with a session. Is there any cleanup?**

*New to Claude Managed Agents. My data analyst session went idle and I've got my HTML report downloaded. Should I do anything with the session itself?*

Yes, archive it. A session is a running agent instance inside an environment's container, and archiving releases that container. With the Anthropic Python SDK:

```python
client.beta.sessions.archive(session.id)
```

Follow the order the Claude Cookbook data analyst example uses: wait for `session.status_idle`, download the outputs through the Files API (beta), and archive afterward. Keep the agent and the environment, since those are created once and reused. Your next conversation gets a new session built from the same agent and environment IDs.